**Five quiet steps in a row from Claude Sonnet 5.5**

Long tool-calling turns can run quieter than a product wants. Have the harness tally back-to-back tool-calling steps in which the user receives neither text nor a progress update. Once the tally reaches a threshold such as five, append a note after the newest tool results asking Claude Sonnet 5.5 to say briefly what it's doing and carry on. With `high` effort and a user-messaging tool, updates become more frequent and the longest gaps shrink, without measurably affecting task quality. Give up after two or three unanswered attempts. The note is sent as a turn-scoped system message (in beta).